**I'm new to the Claude API. Is there a number that tells me whether Claude is really requesting multiple tools per response?**

Compute the average count of `tool_use` blocks per assistant message. A `tool_use` block is one tool request inside Claude's response, and a response can hold several. Include only the messages that contain at least one such block, so plain-text replies stay out of the denominator.

An average greater than 1.0 indicates that parallel tool calls are working. For example, 12 `tool_use` blocks spread over 5 tool-calling messages gives 2.4. An average of exactly 1.0 means every tool-calling message held a single call. In that case, check that your tool results go back together in one user message and consider a stronger system prompt.